**Our architect wants to start cost work with a two-model design. I'd rather do something simpler first. Who's right?**

Start simpler. For any workload on any Claude model, two steps are free: turn on prompt caching, which bills the repeated prefix of a prompt at the cache-read rate instead of the input price, and trim tokens you don't need. Caching comes before every other lever, and in Anthropic's measurements it was usually the largest.

Multimodel designs are narrower. An advisor suits a lower-cost model that stalls only on hard decisions, and an orchestrator suits work that exceeds one context window. Check whether either situation describes your workload after caching and trimming are in place.